**A stale copy of a refresh token can end billing**

Consider two replicas of a back end, where one still holds a customer's previous refresh token. The first replica refreshed the customer a minute ago, which replaced that token. When the second replica now presents the old copy to `auth.claude.com`, more than 30 seconds have passed, so the damage goes beyond one failed call. All of the customer's tokens are revoked, and billing them is impossible until they link again. Linked billing in Claude Platform OAuth (beta) answers this request with `invalid_grant`, ends the connection, and shows the customer as **Unlinked**.